**How to run the baseline review of a scheduled repository reviewer**

These steps follow the Claude Cookbook recipe that builds a scheduled review agent with the Claude Agent SDK for Python. The helper `run_review` streams one agent run and returns its session id, subtype and structured payload.

1. Leave `resume` unset. This makes a cold run, in which the agent reads the entire repository and replies in the first-review schema.
2. Put a unique id in the prompt and have the agent echo it as `review_id`.
3. Ask for correctness or security problems tied to a specific file and function. Each finding gets a one- or two-sentence summary and an id such as F1 or F2. The verdict is "concerns" for at least one finding and "ok" for a clean repository.
4. Catch `ResultError`, which the SDK raises for a terminal error result, print one failure line, and re-raise so that no success line follows.
5. Check the outcome even when nothing was raised.

```python
FIRST_REVIEW_ID = f"review-{uuid.uuid4().hex[:8]}"

try:
    first = await run_review(
        repo=REPO_DIR,
        label="run-1",
        prompt=FIRST_PROMPT,
        schema=FIRST_REVIEW_SCHEMA,
        max_turns=FIRST_RUN_MAX_TURNS,
    )
except ResultError as exc:
    cost = (exc.data or {}).get("total_cost_usd")
    cost_str = f"{cost:.4f}" if isinstance(cost, (int, float)) else "n/a"
    print(
        f"REVIEW-CYCLE-INCOMPLETE stage=run-1 subtype={exc.subtype} "
        f"reason={exc.terminal_reason} cost_usd={cost_str}"
    )
    raise
if first.subtype != "success" or first.session_id is None or not first.payload:
    print(f"REVIEW-CYCLE-INCOMPLETE stage=run-1 subtype={first.subtype}")
    raise RuntimeError("run 1 did not complete; there is no session to resume")
```

The last check stops the cycle on a non-success subtype, a missing session id or an empty payload, since the follow-up would have no session to resume. A completed baseline yields a verdict, finding ids, and the `session_id` for the next scheduled run.